# Review Checklist: Names and Strings in a Bedrock Agent's Tools

This checklist covers `tools.custom` and `tools.mcp_toolset` entries on the `anthropic_beta_bedrock_agent` resource, the Anthropic Terraform provider's Managed Agents agent on Amazon Bedrock. A custom entry defines a tool that the client runs. An MCP toolset entry configures the tools that come from one MCP server.

**For each custom tool**

1. Confirm that `name` is unique.
2. Count its length, which must fall within 1-128 characters.
3. Check its characters. Letters, digits, underscores and hyphens are the permitted ones, so `get-report_2` fits and `get.report` does not.
4. Read `description` as the agent would. The string describes what the tool does and is shown to the agent to help it decide when to use the tool.
5. Verify that `input_schema` is a string. It holds the JSON Schema that defines the input parameters the tool expects.

**For each MCP toolset**

6. Find the value of `mcp_server_name` in the `mcp_servers` array. The two must match.
7. Check that `mcp_server_name` is within 1-255 characters, a longer limit than the one on custom tool names.
8. Look at where each setting sits. `default_config` is the default configuration for all tools from that server, and `configs` is a list of per-tool configuration overrides.
9. Make sure the entry uses no other attributes. `configs`, `default_config` and `mcp_server_name` are the three it has, and the schema marks all of them optional.